**Q: I'm new to the Claude Cookbook's "Content policy enforcement with Claude" notebook. I assumed each ad trips at most one rule. What happens if it trips a mild one and a serious one together?**

Several rules can fire on a single sample. Each compiled rule carries an action such as `flag` (send for review) or `block`, and in the notebook's full evaluation run, samples that fired both kinds came out as block. The synthetic New Jersey sportsbook ad is the example: it fired the flag rule `3.1b_text_coverage_medium` and the block rule `5.1_nj_gambling_helpline`, and the decision was block. Clean samples that fired nothing, such as the sneaker ad and the blender listing, came out as approve.